**Claude in Chrome: installation and sign-in problems**

The Claude in Chrome extension requires an active paid subscription, so the plan is worth verifying when it won't install or sign in. Eligible plans are Pro, Max, Ultra, Team, and Enterprise. Team and Enterprise users should also confirm with their admin that the extension is enabled for the organization. Two more fixes apply: clear the browser cache and cookies for claude.ai, and sign out of the Claude account and back in.